# Decision Guide: Should a RAG System Add Chunk Summaries?

Retrieval Augmented Generation (RAG) gives Claude passages from your knowledge base to answer from. The Claude Cookbook RAG guide (July 2, 2024) offers a Python technique called summary indexing, in which Claude summarizes every document chunk and the summary is embedded along with the chunk. Four questions help you decide whether to adopt it.

**Is the basic pipeline failing on your questions?** Evaluate first. In the guide's recorded Basic RAG run, with Claude 3 Haiku generating and Claude 3.5 Sonnet judging, some questions were answered correctly with no summaries at all. Asked for Anthropic's IPv6 address range, the pipeline returned `2607:6bc0::/48`, identical to the reference answer. Other questions failed, and those are the ones to re-check after a change. Results will differ on current models.

**Can you add a preprocessing step?** The step has three parts: load the original chunks, have Claude write a summary of 2-3 sentences for each, and store the original content and the summary in a new JSON file. The guide names that file `data/anthropic_summary_indexed_docs.json` and makes one `claude-haiku-5-5` call per chunk, so the number of calls grows with the number of chunks.

**Can you describe your knowledge base briefly?** The summarization prompt opens with a short description of the whole collection. The guide's version says that the documents contain model details and documentation on Anthropic's APIs. Another corpus needs its own description.

**Do your chunks have headings?** Along with that description, the prompt passes each chunk's heading and text. It requests the key points in concise form and tells Claude that the summary will serve as a key part of the search pipeline when user queries are answered.

Improved retrieval is described as a potential outcome, so run the same evaluation before and after the change.